**Q: Header only, no field set, Claude Fable 5.2. Still got a 400 on an edited transcript. Bug?**

That's expected. The preserved-thinking check, which requires each replayed thinking block to match the conversation that produced it, is enforced by default on Claude Fable 5.2. The same holds for the 5.6 models and Claude Mythos 5.2, and for Claude Mythos 5.1 on the Claude API, Vertex and Foundry. On those, sending only the preserved-thinking header does not soften anything: a mismatching request gets the 400. On other models with preserved thinking, a request that leaves the `drop_block`/`error` field unset can succeed with no dropped blocks and no 400, which is probably the behavior you were expecting. A clean response there does not prove the history was unedited.